The request body of Create User Profile (`POST /v1/user_profiles`, a beta Claude API endpoint) has two levels. `name` and `metadata` sit at the top. The `external_user_details` object holds what the platform states about its customer: account status, country, entity type, onboarding time and the platform's own reference ID. The legacy beta headers `user-profiles-2026-03-24` and `user-profiles-2026-08-18` do not accept `external_user_details`.

```json
{
  "external_user_details": {
    "account_status": "active",
    "country": "US",
    "entity_type": "business",
    "onboarded_at": "2024-11-02T08:15:00Z",
    "reference_id": "user_12345"
  },
  "metadata": {},
  "name": "Example User"
}
```